**Failed connection after a rejected helper credential**

A connection reported as failed, rather than as needing authentication, is what Claude Code shows when an MCP (Model Context Protocol) server rejects a helper-generated credential during connection. The remedy is to correct the credential that the helper command returns and then reconnect from `/mcp`, which re-runs the command. OAuth offers no fallback for that server: Claude Code treats the credential as the server's authentication whenever an `Authorization` header appears in the output of the server's `headersHelper`.